The Compliance API's generated-file download and metadata endpoints accept every ID found in a chat message's `generated_files` array. That was not always true. Until December 11, 2026, a bug caused these endpoints to reject IDs beginning with `claude_file_`, answering with status 400 and the message `Invalid claude_gen_file_id format`. Because of those rejections, an export made while the bug was present could miss files.